Downloading a file and entering sensitive information into a page are examples of sensitive actions, and Claude checks with the user before taking them. That safeguard applies in the Claude in Chrome Cowork side panel under "Manually approve," even though this panel has no plan to approve at the outset. A separate limit covers certain other actions, which stay blocked whichever of the three permission modes is selected.